Any Claude model that streams through the Messages API can have its response stopped by a safety classifier, whichever platform serves it: Microsoft Foundry, Claude Models on Google Cloud in its Anthropic managed or Google managed form, Amazon Bedrock, Amazon Bedrock (bedrock-runtime), Claude Platform on AWS or the Claude API. Managed Agents sessions can meet the same behavior, in beta, on the Claude API and Claude Platform on AWS. The behavior is called a streaming refusal, and it is always on in both APIs.